When a library's label printer goes offline, the cataloguing assistant deletes the printing tool from its request so that the model stops trying it. Each deletion costs Claude Fable 5.1 the reasoning it had built up about the batch of books.

The `tools` array is part of what preserved thinking on the Claude API records in each `thinking` block's `signature`, and removing an entry breaks the match. A tool whose provider goes away is never removed from the array.

To withdraw the tool, append a `role: "system"` message containing a `tool_removal` block, using beta `mid-conversation-tool-changes-2026-07-01`, and leave the definition in `tools` exactly as it was. A system message with a tool change must follow a user message, such as the `tool_result` turn. If the model still calls the withdrawn tool, the app returns an ordinary "not available" error.